A maths-tutoring site in PHP printed Claude's answers with `$message->content[0]->text`, and for a while that worked. Once the developer enabled extended thinking, where Claude reasons before answering, the same line began throwing.

In the Anthropic PHP SDK, `$message->content` is an array of polymorphic blocks, meaning its elements can be objects of different classes: `TextBlock`, `ToolUseBlock` or `ThinkingBlock`. Reading `->text` on the first element throws whenever that element is not a `TextBlock`. With extended thinking enabled, a `ThinkingBlock` can come first, which is what broke the tutoring site.

The fix is to select blocks by type, regardless of their position:

```php
foreach ($message->content as $block) {
    if ($block->type === 'text') {
        echo $block->text;
    }
}
```

This loop skips thinking and tool-use blocks and prints only the answer text.